**Where Anthropic taught prompt engineering, as of July 2024**

Someone who wanted to study prompt engineering concepts through examples had Anthropic's tutorial on GitHub. For a lighter-weight version, Anthropic provided a tutorial in Google Sheets. Those were the two tutorials named in an expected answer from the evaluation set of the Claude Cookbook's RAG (Retrieval Augmented Generation) guide, whose publication date was July 2, 2024.